**Q: Install steps for Anthropic's productivity plugin?**

Two commands, run in this order:

```
claude plugin marketplace add anthropics/knowledge-work-plugins
claude plugin install productivity@knowledge-work-plugins
```

The first adds Anthropic's knowledge-work-plugins GitHub repository as a plugin marketplace. The second installs the plugin named `productivity` from that marketplace, which is why the identifier takes the form `productivity@knowledge-work-plugins`. The plugin you get provides task management, workplace memory and a visual dashboard. It is primarily designed for Cowork, Anthropic's agentic desktop application, though it also works in Claude Code.